A call without an event is one of the things that OpenTelemetry tracing omits in Claude Managed Agents sessions that use async tools. The platform, in beta under the header `managed-agents-2026-04-01`, supports OpenTelemetry spans for these sessions, yet it produces no span for a call that has no event. Scripts are left out in the same way. As a result, the spans in a trace are not a guaranteed list of every call made during the session.